# Study notes: billing, usage limits and model choice in Claude Code 2.1.327

Four changes in Claude Code 2.1.327 (November 17, 2026) bear on how work is attributed, which model does it, and when it continues.

1. **Naming a billing group.** The `attributionProject` setting was added so that a session can name its billing group. The feature has a precondition: it is for Claude apps gateways that set `admin.billing_group_tag`.

2. **Billed classifier requests.** Auto mode, the permission mode that relies on a safety check, has a notice about falling back to billed classifier requests. The release reworded it to announce that an upcoming release removes the fallback. After that, every action the fallback would have checked will be either asked about or denied.

3. **Paused workflows.** When a workflow in the terminal pauses at a usage limit, logging in was changed to leave it paused. The pause lasts until the earlier login returns or the user types a prompt.

4. **Resumed subagents.** A subagent launched without a model was changed to stay on its original model when resumed. Switching the session's model with `/model` in between does not move it. A related change made a subagent that is resumed by a sibling's message follow the session's permission settings, so it may ask for permission, or be refused where nobody can answer.

**Check yourself.** A user launches a subagent without naming a model, runs `/model`, and then has the subagent resumed. Which model does it use on 2.1.327? It uses the one it started on.